# Troubleshooting: one error enum does not fit every server tool result

**Applies to:** the beta Messages API of the Claude API (`POST /v1/messages`), in applications that validate content blocks before sending them.

**Symptom:** Your own validator rejects a legitimate error block, such as one with `file_not_found` or `model_not_found`, or it lets `output_file_too_large` through on a block that does not define it.

**Cause:** The validator uses a single list of `error_code` values, while each server tool result block defines its own list.

**Fix:** Choose the list by the `type` of the error object found in the block's `content`.

| Error `type` | Allowed `error_code` values | `error_message` |
|---|---|---|
| `code_execution_tool_result_error` | `invalid_tool_input`, `unavailable`, `too_many_requests`, `execution_time_exceeded` | not defined |
| `bash_code_execution_tool_result_error` | the same four, plus `output_file_too_large` | not defined |
| `text_editor_code_execution_tool_result_error` | the same four, plus `file_not_found` | optional |
| `tool_search_tool_result_error` | the same four | optional |
| `advisor_tool_result_error` | `max_uses_exceeded`, `prompt_too_long`, `too_many_requests`, `overloaded`, `unavailable`, `execution_time_exceeded`, `model_not_found` | not defined |

The advisor list is the one that departs from the pattern. It has seven values, and `invalid_tool_input` is not among them.

**Check the success branches too.** An error is only one of the shapes that `content` can take. A `code_execution_tool_result` may hold a `code_execution_result` or an `encrypted_code_execution_result` instead. A `tool_search_tool_result` may hold a `tool_search_tool_search_result`, which lists tool reference blocks in `tool_references`. Both of these outer blocks require `content` and `tool_use_id`, with `cache_control` optional, so confirm that the validator checks those two required fields whichever branch is present.